While planning a tool that updates menus in a restaurant chain's back-office desktop app, a network engineer asks which address and login to hand Claude so that it can reach the virtual machine.

There is nothing to hand over for that purpose, because with the computer use tool (`computer_toolset_20260801`) Claude doesn't connect directly to the computing environment. The developer's application sits in between and does four things:

1. It receives Claude's tool use requests, which arrive as `tool_use` blocks in the Messages API response.
2. It translates them into actions in its own environment, for example carrying out a `left_click` at the given coordinate.
3. It captures the results, such as screenshots and command outputs.
4. It returns those results to Claude as `tool_result` blocks in a new `user` message.

The program that needs access to the virtual machine is therefore the chain's own application.